Two people at a crop-forecasting company need the text of messages that Anthropic flagged. An agronomy lead wants an occasional look from her laptop, and a backend developer wants an unattended service to collect them.

On Claude Platform, both needs are met by an access token with the `flagged_messages:read` scope, used with the beta Safety Cases API in the Compliance API. A Safety Case is what Anthropic sends for investigation, and it lists the flagged messages. Getting the token requires the admin role in your Claude Console organization, and there are two routes. CLI sign-in on your own computer suits the laptop, while Workload Identity Federation suits the service.

```bash
ant auth login --profile flagged-messages --scope flagged_messages:read
```

Either way, the token covers every workspace in its organization, even when it was obtained for one workspace. The CLI sign-in also switches the active profile for every client on that computer.